`ant` versions earlier than 2.17.0 say nothing when `ANTHROPIC_PROFILE` points at a profile that doesn't exist. The Anthropic CLI skips the missing profile (a profile being a Claude API login saved by `ant auth login`) without printing a note, and it does not try the active profile as a substitute. Unless an API key, an auth token, Workload Identity Federation settings or platform settings are present, the request is sent with no credential.